A Go build fails when some Anthropic SDK imports use `github.com/anthropics/anthropic-sdk-go/v2` and others use the path without `/v2`. A project that has not moved to `/v2` can still add the beta client for Claude Models on Google Cloud (Anthropic managed), provided its SDK is v1.83.0 or later and every import stays on the bare module path. The matching package is this one:

```go
import "github.com/anthropics/anthropic-sdk-go/googlecloud"
```